**`CLAUDE_CODE_DISABLE_FEEDBACK_SURVEY` and `feedbackSurveyRate`**

`CLAUDE_CODE_DISABLE_FEEDBACK_SURVEY` turns off Claude Code's session quality survey, the "How is Claude doing this session?" prompt, when set to `1`:

```
CLAUDE_CODE_DISABLE_FEEDBACK_SURVEY=1
```

Setting `DISABLE_TELEMETRY`, `DO_NOT_TRACK`, or `CLAUDE_CODE_DISABLE_NONESSENTIAL_TRAFFIC` disables the survey as well. `feedbackSurveyRate` is the alternative for changing how often the survey appears without removing it. It goes in the Claude Code settings file and takes a probability between `0` and `1`.